Getting approval to start API calls was easier for one energy company because Claude was already integrated with Google Cloud and security issues were addressed. That account comes from Data Scientist Dr. Marwan Sherri, whose employer had sensitive data and needed enterprise-grade security for it. Anthropic's case study says that security was paramount in the choice of Claude on Google Cloud, and the company that made that choice was AES.